Claude Opus 5.5 is the refusing model in Anthropic's worked pricing example for Claude Platform, declining a request of 20,000 uncached input tokens before any output. If the refusal's category is not billed, that attempt costs $0. If it is billed, the input is charged at $4 per million, giving $0.08 USD. A Claude Opus 4.8 retry then adds $0.125, assuming an equal input count on both models, so the totals are $0.125 unbilled and $0.205 billed.